**Q: Need a "stop everything" button and a "stop this agent" button for Claude Managed Agents. Two different APIs?**

Both use the same `user.interrupt` event in Claude Managed Agents (beta). The difference is whether you include `session_thread_id`, which names one agent's session thread. To stop a specific thread in Python:

```python
client.beta.sessions.events.send(
    session.id,
    events=[{"type": "user.interrupt", "session_thread_id": thread.id}],
)
```

Omit `session_thread_id`, and the event interrupts every non-archived thread in the session, the primary thread included:

```python
client.beta.sessions.events.send(
    session.id,
    events=[{"type": "user.interrupt"}],
)
```

Sessions with dynamic workflows are an exception to "stop everything": an interrupt ends no workflow run, and naming a run's thread stops nothing.